**A colleague told me a plugin skill's instructions should be addressed to Claude and not to the person using it. True?**

That matches the best practices in `/plugin-dev:create-plugin`, the Claude Code plugin-building workflow in Anthropic's plugin-dev plugin, which says skill instructions are written "FOR Claude (not TO user)." It is one of seven practices applied throughout the workflow. The others are third-person skill descriptions, imperative form in skill bodies, strong trigger phrases, `${CLAUDE_PLUGIN_ROOT}` for portability, progressive disclosure (lean skills, with detail kept in references and examples), and security-first design. Security-first here means using HTTPS and having no hardcoded credentials in the plugin.